**Briefing: what Claude Ship costs and how to control it**

Claude Ship is Anthropic's product for taking a pull request through review, fixes, and an approval decision. It launched in beta on November 23, 2026 and consists of Code Review, PR Steward (the fixing agent), and Claude Approvals (the agent that applies a team's approval policy).

**Billing basis.** Usage is billed on tokens, so turning the product on can add to an organization's costs. Four things drive the amount:

- the number and size of the pull requests covered;
- the review level;
- how often reviews run;
- how much work PR Steward does.

A developer who runs the `/ship` command is counted as ordinary Claude Code usage.

**Claude Approvals.** This agent has no base charge, but two policy features cost money. Classifiers written into a policy are billed on the tokens they consume. A policy that uses Claude's review sets off a Code Review that is billed, and this holds in observe mode too.

**Controls.** Admins can set spend limits for Code Review and PR Steward. For each repository they also select the review level (Quick, Standard, or Deep) and the timing of reviews, both of which are among the cost drivers above. Teams keep their current tools, since Claude Ship works with existing branch protection and required checks.

**Launch credits.** Anthropic offered eligible Claude Enterprise organizations at least $10,000 in Claude Ship credits. The deadline to claim them is January 15, 2027, and they must be used within 30 days of claiming. Terms apply.